The `max_iterations` option sets an upper limit on how many times the Claude SDK tool runner (beta) loops. C# and PHP spell it `maxIterations`, Java uses `.maxIterations()`, and Go uses `MaxIterations`. It is worth setting when you take over message history, meaning you modify the runner's messages inside the loop. In that case, also make your modifications conditional, so a turn without tool calls can still end the loop. A Python example, where `get_weather` is a tool you defined:

```python
runner = client.beta.messages.tool_runner(
    model="claude-opus-5-6",
    max_tokens=1024,
    max_iterations=10,
    tools=[get_weather],
    messages=[{"role": "user", "content": "What's the weather in San Francisco?"}],
)
```